Users who belong to none of the groups in an organization's Claude Code managed-settings assignment list can be covered by a catch-all profile, although a list does not need to have one. When the list is replaced, the Claude Compliance API logs `org_claude_code_managed_settings_assignments_updated`, and that record gives the catch-all profile's `cmsp_...` tagged ID in `catch_all_profile_id`. An unset value is what a list without a catch-all produces.